**`client.beta.vaults.create` in the Ruby SDK (Claude Managed Agents)**

`client.beta.vaults.create` makes a new vault, the Managed Agents object that stores credentials for MCP servers. The method lives under the Ruby SDK's `beta` namespace. It accepts a `display_name` and a `metadata` hash, where a key such as `external_user_id` can be recorded. The returned object has an `id` that begins with `vlt_`.

```ruby
vault = client.beta.vaults.create(
  display_name: "Alice",
  metadata: {external_user_id: "usr_abc123"}
)
puts vault.id # "vlt_01ABC..."
```